Workspaces in the Anthropic API Console allow user permissions to be assigned at the workspace level. A Workspace is a unique environment for organizing the resources of a Claude deployment setup, such as API keys and settings. Anthropic listed this capability as "Streamline access control" in its September 10, 2024 announcement and said that assigning permissions this way improves account security.